**Body parameters of Update Organization Webhook Endpoint**

The Update Organization Webhook Endpoint request in the Claude API (`POST /v1/organizations/webhooks/{webhook_endpoint_id}`) accepts five body parameters: `description`, `enabled_events`, `name`, `state` and `url`. All five are optional, and only those that are sent get changed. The operation is part of a beta that Anthropic turns on per organization and that organizations with HIPAA readiness enabled cannot use. Each request must include `anthropic-beta: webhooks-2026-10-07`, or it returns `404`.